# The callback in Sign in with Claude

Sign in with Claude, a Beta Service whose endpoints, parameters and behavior can change, lets people log in to your application with their Claude account. Your back end begins each sign-in by storing a random `state` value with the user's browser session and redirecting the browser to `auth.claude.com`. The *callback* is the redirect that returns the browser to your app's redirect URI afterward.

An approved sign-in produces a callback with three query parameters: a one-time `code`, the issuer `iss`, and `state`.

```text
https://app.example.com/claude/callback?code=AUTH_CODE&iss=https%3A%2F%2Fidentity.anthropic.com%2Fusers&state=RANDOM_STATE
```

When the user declines, `error=access_denied` and an `error_description` take the place of the code, while `iss` and `state` are still included.

Every callback goes through three checks, in a fixed order.

**First comes `state`.** It has to equal the value saved when the sign-in began, and the back end reads that saved value from the session of the browser making the request. A back end that uses the incoming `state` as a lookup key is exposed to forwarded links, which can sign your user in as another person.

**Second is `iss`.** This parameter identifies who issued the sign-in. Once URL-decoded, it must be exactly `https://identity.anthropic.com/users`. That host differs from `auth.claude.com`, which sends the redirect, and the difference is expected.

**Third is `error`.** Its presence ends the attempt, and the app tells the user that the sign-in didn't complete. The message shouldn't say that they declined, since `access_denied` also comes back when a user isn't able to approve the request.

A missing or mismatched `state` or `iss` stops processing as well. In that case the back end redirects to an error page, which takes the code out of the address bar.